**Does TinyFish for Claude have tools for opening and closing its cloud browsers, and anything for checking usage?**

Both are covered. The TinyFish plugin for Claude manages cloud browser sessions through three tools: `create_browser_session`, `list_browser_sessions`, and `close_browser_session`. For usage, its tool list in the Claude marketplace includes `get_search_usage` and `list_fetch_usage`, named after the plugin's web search and fetch features. Two further tools on that list are `get_wallet` and `guide_next_step`. All seven sit alongside TinyFish's separate tools for search, fetch, web automation, and website monitoring.